A maintainer of an open-source Model Context Protocol (MCP) client has read a short overview of how servers can hand back a handle for slow tool calls and let the client check on them later. Before writing any code, he wants the complete rules, because a summary is not enough to build a correct implementation on.

What he read about is MCP Tasks, the MCP extension for asynchronous execution of long-running operations, identified as `io.modelcontextprotocol/tasks`. Its full specification and documentation live on GitHub in the `modelcontextprotocol/ext-tasks` repository:

```
https://github.com/modelcontextprotocol/ext-tasks
```

That repository is where he should go to work out the details behind the flow he has seen outlined, in which a server returns a `CreateTaskResult` and the client follows up with `tasks/get`, `tasks/update` and `tasks/cancel`.